**Shape of `sandbox.ignoreViolations`**

`sandbox.ignoreViolations`, the Claude Code setting that suppresses sandbox violation reports, is an object. Each key is a substring matched against the command, and the key `*` matches every command. Each value is an array of violation substrings to ignore for that command, usually paths. The setting is unset by default, so every violation is reported. It can go in any settings file (user, project, local, or managed), with limits on project and local settings.

```json
{
  "sandbox": {
    "ignoreViolations": {
      "*": ["/etc/hosts"]
    }
  }
}
```